A server that forwards `/webhook` to `/webhook/` with a redirect will lose its Claude Managed Agents webhook deliveries the first time an event is sent. Anthropic does not go to the new location and makes no second attempt, and it disables the endpoint immediately. The registered URL must therefore be the one that replies directly. An endpoint shut off this way shows `auto-disabled: endpoint URL returned a redirect (3xx)` as its `disabled_reason`, and any `3xx` status produces that result.